**Traffic to the Claude Messages API is tiny today, yet our Python logs say "rate limited" over and over. What else could it be?**

Check whether you've hit the monthly spend cap. The Messages API reports that with HTTP 429 as well, together with the error code `enforced_spend_limit_reached`. If your code has only an `anthropic.RateLimitError` branch, or lists it first, the cap gets labeled as rate limiting. Put the spend-cap class above it, using the latest SDK version:

```python
import anthropic

client = anthropic.Anthropic()

try:
    client.messages.create(
        model="claude-opus-5-6",
        max_tokens=1024,
        messages=[{"role": "user", "content": "Hello, Claude"}],
    )
except anthropic.EnforcedSpendLimitReachedError as e:
    print("Monthly spend cap reached:", e.api_message)
except anthropic.RateLimitError as e:
    print("Rate limited. Request ID:", e.request_id)
```

In this order, `RateLimitError` receives only the remaining 429 responses.